A data analyst at a food bank wrote a small Python program that lets an AI model check donation records. She rarely ships software and wonders what the basic checks are before anyone else connects to it.

Her program is an MCP (Model Context Protocol) server, the kind that lets LLMs interact with external services through tools. The mcp-builder skill in Anthropic's anthropics/skills GitHub repository gives two build and test steps for Python servers in Phase 3, Review and Test. The first verifies syntax:

```
python -m py_compile your_server.py
```

She would replace `your_server.py` with her own file name. The second step is to test the server with MCP Inspector. For more detailed testing approaches and a quality checklist, the skill refers to its language-specific guides, which include a Python Implementation Guide.